**How to start an upgrade to version 3 of the Anthropic Java SDK**

The Anthropic Java SDK is the Java software development kit (SDK) kept in the `anthropics/anthropic-sdk-java` repository. It has a version 3, and a project on an earlier version reaches it by following a migration guide, which is a set of instructions for moving from one version of a library to another. For this SDK, the guide is published in the Claude API docs.

A Java developer who plans the move can work in this order:

1. Confirm that the project uses the SDK from `anthropics/anthropic-sdk-java`, since the version 3 discussed here is a version of that Java library.
2. Check which version the project currently depends on. The upgrade concerns projects that are not yet on version 3.
3. Open the Claude API docs and find the migration guide.
4. Follow the guide to carry out the upgrade.

The third step is about location. Although the SDK lives in `anthropics/anthropic-sdk-java`, that repository refers anyone upgrading to version 3 to the Claude API docs for the migration instructions.